`expires_at` is the field in the Admin API that reports a Claude API key's expiration. An expiration is the end date that can be chosen for a key when it is created in the Claude Console. Reading this field is the way to check that expiration by API.

```
expires_at
```